An operations analyst is setting up a request in a no-code automation tool to fetch her Claude organization's roles. The tool shows an empty table of name-and-value rows to send along with the URL, and she needs to know which names belong there.

Those rows are HTTP headers. The List Compliance Roles endpoint of the Claude Compliance API, `GET /v1/compliance/organizations/{org_uuid}/roles`, lists two of them. `anthropic-version` is a string and is not marked optional. `x-api-key` is an optional string. A request can look like this curl call, which sets `anthropic-version` to `2026-10-21`, leaves out `x-api-key` and sends a Compliance API key in an `Authorization` header:

```bash
curl https://api.anthropic.com/v1/compliance/organizations/$ORG_UUID/roles \
    -H 'anthropic-version: 2026-10-21' \
    -H "Authorization: Bearer $ANTHROPIC_COMPLIANCE_API_KEY"
```

She copies those two header names and values into the tool's table.